# Interface spec: the EFS column in an internal customer dashboard

**Purpose.** Staff at a platform offering Enterprise Frontier Safeguards (EFS) through Claude Platform see each customer's EFS state. The backend is written in Java.

**Data.** The column reads two fields from the customer's user profile. `programs.efs` holds the status, and Java represents its `null` as `Optional.empty()`. `policyAttestations` (`policy_attestations` in the API) holds the mark that records the customer as eligible. It is retrieved with the `platform-efs-attestation-2026-11-05` beta, and a mark typed `unspecified`, as one made in the Claude Console might be, is displayed as marked.

**Labels.**

- *Declined* appears when the status reads `rejected`, which is how a decline of a marked profile normally shows. An empty status never gets this label, because it doesn't say whether Anthropic declined the profile.
- *No status* appears for an empty value. Its tooltip names the two causes: our organization isn't set up for programs, or the customer isn't marked as eligible.

**Next-step hints for *No status*.**

- Customer applied to Anthropic directly: no mark exists, and the status can be empty until Anthropic approves them. Re-read the individual profile without any beta starting with `user-profiles-`. If nothing changes, ask the customer where their application stands.
- Unmarked customer whom we found eligible: create and mark the user profile.
- Marked customer, still empty after the re-read and a confirmed mark: ask the Anthropic account team.

**Guardrails.** The hint to mark is hidden for any customer we haven't found eligible. It's also hidden for the user profile that stands for our whole application, which must not be marked.